**Decision guide: when a Zoom raw video frame needs rotating**

Raw video streams from the Zoom Windows Meeting SDK may arrive rotated. Each frame is a `YUVRawDataI420*` object, and alongside `GetStreamWidth()`, `GetStreamHeight()` and the plane accessors `GetYBuffer()`, `GetUBuffer()` and `GetVBuffer()`, it offers `GetRotation()`. That method returns 0, 90, 180 or 270 degrees. The raw video capture guide in the Zoom plugin for Claude pairs each value with an action in OpenCV, the image library that it uses:

- **If the value is 0**, the frame has normal orientation and needs no rotation.
- **If the value is 90**, apply `cv::rotate` with `cv::ROTATE_90_CLOCKWISE`.
- **If the value is 180**, apply `cv::rotate` with `cv::ROTATE_180`.
- **If the value is 270**, apply `cv::rotate` with `cv::ROTATE_90_COUNTERCLOCKWISE`.

Any nonzero rotation should be handled before the frame is displayed or processed. The guide's helper returns the image unchanged for a value it does not list:

```cpp
cv::Mat RotateImage(cv::Mat& image, int rotation) {
    cv::Mat rotated;
    switch (rotation) {
        case 90:
            cv::rotate(image, rotated, cv::ROTATE_90_CLOCKWISE);
            break;
        case 180:
            cv::rotate(image, rotated, cv::ROTATE_180);
            break;
        case 270:
            cv::rotate(image, rotated, cv::ROTATE_90_COUNTERCLOCKWISE);
            break;
        default:
            rotated = image;
            break;
    }
    return rotated;
}
```

This helper takes a `cv::Mat` rather than a Zoom frame. The guide's PNG routine shows how a frame becomes one. It allocates `cv::Mat yuvImage(height + height/2, width, CV_8UC1)` and copies in the Y plane at the start, the U plane at offset `width * height` and the V plane at offset `width * height * 5/4`. A call to `cv::cvtColor(yuvImage, bgrImage, cv::COLOR_YUV2BGR_I420)` then produces a BGR image, which `cv::imwrite` saves as a PNG.